Legal summarization, commerce agents, ticket routing, content moderation, and customer support agents look like very different projects, yet all of them can be built with Claude, which is designed to excel in a variety of tasks. A developer working on any one of the five can learn how to build it from an in-depth production guide. Anthropic groups these under the title "Guides to common use cases."